Hana leads a weekly study group for junior developers. She needs code that everyone can begin from, and a reference that she can compare against when someone's version misbehaves.

The MCP chatbot project in the Claude Academy course "Claude with Google Cloud's Vertex AI" supplies both in the Downloads section at the end of its project setup lesson:

- `cli_project.zip` is the starter project, the command-line chatbot that learners build on.
- `cli_project_COMPLETE.zip` is the finished version, for checking one's work.

Each member downloads `cli_project.zip`, extracts it to a preferred development directory and opens a code editor in the project folder. The included `README.md` has detailed setup instructions, which cover adding an Anthropic API key to the `.env` file and installing dependencies with UV (recommended) or pip.